`ZOOM_VIDEO_SDK_KEY` is the environment variable that holds a Zoom Video SDK app's identity. The Video SDK environment variable reference in the Zoom plugin for Claude, part of Anthropic's knowledge-work-plugins repository, marks it as required. Its value is found in Zoom Marketplace by opening the Video SDK app and going to App Credentials.